# Lab Notebook: Testing One Result From a Claude API Latency Search

*Hypothetical notes from a measured latency search, in which many speed changes to a Claude API workload are compared on an eval. The baseline is the current setup.*

**Entry 1.** The result under test differs from the baseline in three ways: caching, a lower effort setting and change X. All three are kept changes. Effort came out of the sweep and not the lever list, yet it counts, as would model, thinking or fast mode.

**Entry 2.** Built three variants, each missing one change. Caching off. Effort restored to the baseline's value. X off. They run in the same passes as the result itself, one removal apiece.

**Entry 3.** Put two more variants in those passes, each adding a change. Y was left out of the combinations. Z was timed on a single request, so it has shown seconds only and has never met the eval.

**Entry 4.** Without caching or without the lower effort, the wait grew. Without X, nothing X targets moved measurably. X is out, because a result with fewer changes is preferred.

**Entry 5.** Y made no difference and stays out. Z helped and goes in. That makes a new result, so the check repeats on it, once.

**Entry 6.** In the final re-run the new result fell below the quality bar. It cannot stand. The next configuration in its tied set takes its place and gets re-run. The next eligible configuration is the other candidate. Breaking the limit on the second wait, the other latency measure in play, would have triggered the same replacement.